Top-level effort, the Claude API setting for how much thinking, tool calling and self-verification a model does, interacts with prompt caching. Changing it partway through a session invalidates the prompt cache, the feature that cuts spend on repeated context. A test that flips from `medium` to `high` inside one session therefore produces a distorted comparison between the two levels. Give every effort level under test a separate session of its own.